"Building Claude Commerce Agents," an on-demand webinar from Anthropic, lists three things that viewers will learn. The first is how to get started with the harnesses, patterns and guardrails for consumer and merchant commerce agents. Patterns of successful deployment come second, and the third topic is key use cases across industries and applications.